An online chess school has a coaching team and a marketing team, and the coaches keep finding their uploaded files changed. The platform engineer's idea is to give each team its own workspace and limit people to theirs.

That plan won't hold on Claude Models on Google Cloud (Anthropic managed). A workspace is a container that owns resources such as files, skills, and batches, but IAM roles are granted on the Google Cloud project. A role therefore applies to every workspace in that project, and a marketer holding `roles/claude.user` has it in the coaching workspace too.

Separate access comes from separate projects, one per team. Each project has its own Anthropic organization, so the setup is repeated in each one, beginning at step 2, which enables the services:

```bash
gcloud services enable claude.googleapis.com \
  anthropic-managed-claude.cloudpartnerservices.goog \
  --project=my-project-id
```

The remaining setup steps follow in each project.